After trimming the prompt of a Claude-powered data-migration agent, a developer sees the cost per run tick upward. He drafts a note to his team: "Shorter prompt made it more expensive, reverting."

That claim needs a noise check. Repeat runs of an identical configuration vary in cost, and a small rise can sit inside that spread. In one measured prompt-cleanup case, both cleanup cells (tested configurations) fell inside the incumbent configuration's own identical-config cost spread, measured later. "It cost more" was therefore within noise. The solid finding was different: the cleanup missed its pre-registered cost interval entirely, landing above the ceiling of the 80% range predicted beforehand.

He should rerun the incumbent, meaning the current configuration, several times unchanged to learn its spread, and compare the trimmed prompt against that. In an eval-driven cost-reduction search, a prediction registered before the run gives him a finding he can defend.